At a streaming startup, an engineer proposes texting subscribers recommendations based on what they watched. No bank, health, school or children's data is involved, so he assumes no sector-specific federal rule could matter.

The use-case-triage skill in the privacy-legal plugin of Anthropic's claude-for-legal repository does not end its federal overlay check at GLBA, HIPAA, FERPA and COPPA. Its last question asks whether the processing touches another sectoral federal regime, and it gives four examples: VPPA for video-viewing records, CPNI for carrier data, DPPA for DMV records, and TCPA for SMS/call consent.

The engineer's idea involves viewing records and text messages, which match the VPPA and TCPA entries. If a regime applies, the skill says the overlay usually supplies the controlling substantive restriction, and Claude is to research and cite the specific provision before continuing.